**Nobody will hand my pipeline a setup token. Am I stuck, or is there another way to get a Claude Enterprise MCP tunnel up?**

There is another way: use your own certificates. That approach is meant for deployments that can't be given a setup token, and equally for those that can't be given access to `api.anthropic.com`. You create the certificate authority (CA), and an Owner or Primary Owner adds it in claude.ai. The tunnel stack then runs with a connect token and doesn't require the setup token or that hostname. Whether you also issue the proxy's server certificate is a separate decision. With only your own CA, the stack's setup component still issues and renews the server certificate for you.